Claude Tag picks up a rotated secret within about a minute after a Bundle credential is updated through the Claude Tag API (beta, Claude Enterprise organizations only). A Bundle credential is what lets Claude work with an outside service from Slack. The switch also reaches work that Claude already has in progress. Leave the old secret valid at the outside service for a few minutes after the update, and revoke it once that time has passed.